Reviewing a pull request for a wedding-planning concierge, a junior developer spots an odd dated string and asks whether it can be deleted:

```python
betas=["mid-conversation-output-config-2026-07-01"],
```

It cannot. The string is a beta header value. On Claude Platform, beta headers open up experimental features and new model capabilities that have not yet joined the standard API. This one enables per-message effort, which the concierge uses on Claude Sonnet 5.6 through the Claude API to drop to a lower effort level after the seating chart is solved. The Python SDK accepts it in the `betas` list of `client.beta.messages.create`.

Without the value, a `system` message holding `output_config.effort` draws a 400 error, `messages.N.output_config: Extra inputs are not permitted`, in which `N` is that message's index in `messages`.